**Do archived tunnels, or only the suspicious one, get checked after an admin login scare?**

*An Owner of our Claude Enterprise organization clicked a phishing link. I planned to look at only the MCP tunnel she set up.*

That scope is too narrow. The "Check each tunnel" procedure covers every active tunnel, whoever created it. Order matters too: when an Owner's account (Owner or Primary Owner) could be compromised, secure the account first and start the check afterward.

The check is part of the response to a compromised MCP tunnel, and you run it when another step sends you there. The archive step does that in your case: if only an Owner's account could be compromised, you check each tunnel first and archive only one that has an unknown certificate or token.